After a code review, a junior developer asks Dmitri how he got Claude Code to handle a tedious cleanup. Dmitri's first instinct is to reply, "I just described the task and iterated a bit." The junior developer would nod and still have nothing to try.

The Claude Code champion kit covers this moment under the behavior "be the person people ask." When a colleague wants to know how something was accomplished, the champion (the teammate encouraging adoption) responds with the actual prompt used, so the colleague can apply it directly to their own task. Dmitri should copy his prompt and paste it as the answer. A concrete, runnable example removes the gap between curiosity and a first successful use, and that gap is where most adoption efforts stall.